Being signed in as someone other than the Primary Owner, or having an unverified email address, can keep you from applying the unified HIPAA configuration in a Claude Enterprise organization. The symptom is a grayed-out Apply unified HIPAA configuration button. When both conditions are met and it remains disabled, the message beside the button gives the next step, and organizations with an account team can contact that team.